A museum's digital lead, Ingrid, is close to launching a visitor guide built on the Claude API. Her staff report that it sounds like a general-purpose chatbot, not like a guide, and that its manner doesn't reliably fit the museum's purpose. The prototype sends only the visitor's messages.

The missing piece is a system prompt, a plain string passed in the `system` parameter of `client.messages.create` that gives Claude guidance on how to respond. System prompts are essential for applications that have to behave consistently and appropriately for their intended purpose, because they turn generic AI responses into specialized interactions that suit a role. Claude tries to answer as someone in the specified role would, and the prompt helps keep it on task.

Ingrid's developer changes the Python call:

```python
client.messages.create(
    model=model,
    messages=messages,
    max_tokens=1000,
    system="You are a friendly museum guide."
)
```